**Q: Symlinked home, Claude Code Bash sandbox. I'm adding real paths so writes work. Do my deny rules need touching too?**

Yes, and before the allowed paths. For every deny entry that matches an allowed path, contains one, or sits inside one, add that entry's real path beside it. Without this, the sandbox may not enforce the entry.

Look through each settings file for `denyRead`, `denyWrite`, `credentials.files`, and the `Read` and `Edit` deny rules. Running `cd ~ && /bin/pwd -P` gives the real path of your home directory, such as `/data/you`. In a permission rule, the real path starts with two slashes:

```
Read(//data/you/work/secrets/**)
```

Leave the original `~/` deny entries in place. An administrator who manages your sandbox settings should be the one to make the edits.